Next sprint, a brewery's PHP batch-tracking assistant moves from plain Claude calls to the SDK's tool runner, and later to Managed Agents. Its API key isn't scoped to one workspace, so the developer must pick one place to set the `anthropic-workspace-id` header, and the client's `extraHeaders` is the first idea.

In the Claude API PHP SDK that choice breaks with the planned move. The tool runner and the Managed Agents methods send `extraHeaders` of their own, which replace the client's, so the workspace header would be dropped. A middleware, a function applied to outgoing requests, sets a header that reaches those methods too:

```php
use Anthropic\Client;
use Psr\Http\Message\RequestInterface;
use Psr\Http\Message\ResponseInterface;

$workspaceMiddleware = function (RequestInterface $request, callable $next): ResponseInterface {
    if (!$request->hasHeader('anthropic-workspace-id')) {
        $request = $request->withHeader('anthropic-workspace-id', 'wrkspc_...');
    }

    return $next($request);
};

$client = new Client(requestOptions: ['middleware' => [$workspaceMiddleware]]);
```

A `workspaceID:` passed on an individual call still takes precedence over it.